**Q: Devil's advocate here. Making a fresh Claude Managed Agents agent each time my script runs means I never have to save any state. What does it really cost me?**

Calling `agents.create()` on every run has three costs.

First, orphaned objects pile up. An agent is a persisted resource, so each run leaves behind another agent object that nothing references afterward.

Second, every invocation pays the latency of the create call before it can start a session.

Third, the versioning model is defeated. Agents are versioned configurations meant to be created once and updated in place. A script that mints a new agent each time ends up with many separate objects instead of versions of one agent.

The state that you are avoiding is a single ID. Create the agent in one-time setup, store its ID in config, an environment variable or a database, and have the script start sessions against it.